Anyone who wants to see which Slack channels Anthropic keeps @Claude in, and what prompts its staff write to it, can watch an on-demand session in which the builders and users of the tool demonstrate their own practice. Cat Wu and Alexander Bricken, both of Anthropic, are its featured speakers. The tool is called Claude Tag, and Anthropic published the webinar under the title "How Anthropic works with Claude Tag in Slack".